Each consumption tier (light, standard or power) in a Claude Enterprise rollout needs a number for its spend cap. That number should come from the organization's own usage history, or from the account team's sizing guidance if it has one. Record the date it was set, and treat it as an opening figure to adjust against real usage, not as a target. Two things bound it: the organization ceiling held by the budget owner, and the surfaces each group actually gets.